**Q: A vendor sent over terms for the AI features in its product. What would Claude for Legal look for if I ran the terms through it?**

The Vendor AI Reviewer reviews vendor AI terms for gaps in four areas: training-on-data, liability, model-change and policy. It is an agent in the `ai-governance-legal` plugin of Anthropic's Claude for Legal repository, and you start it with this command:

```
/ai-governance-legal:vendor-ai-review
```

Treat the review as a draft for an attorney. Anthropic states that a risk flag or checklist item in these plugins is an aid to the reviewing attorney's own analysis and not a statement of Anthropic's view of the law.